**"Headers" and "OAuth" in the Enterprise Admin Console: fixing HTTP 401 in Claude for M365**

"Headers" and "OAuth" are the Enterprise Admin Console settings to review when an MCP server configured there gives an HTTP 401 connector error in the Claude for M365 add-in on a third-party platform deployment. Check that the entries under "Headers" are still valid on the server. If the server needs a credential, set "OAuth" to "Auto-register (dynamic client registration)" so that members sign in. After that change, the server must meet the add-in's OAuth sign-in requirements.